pyright-lsp is a plugin for Claude Code that supplies a Python language server, namely Pyright. A language server is a program that analyzes source code in a given language and reports what it finds to another tool. According to the plugin's README, pyright-lsp gives Claude Code static type checking and code intelligence for Python. It lives in the `plugins` folder of the `anthropics/claude-plugins-official` repository on GitHub, the folder reserved for internal plugins that Anthropic develops and maintains.